**Is there any Security posture mismatch that skips the wait for a second run?**

Yes, one is flagged for review immediately. In the daily comparison of stored Activity Feed activities with Compliance API results, a Look into verdict is normally acted on only when the next run that reads the organization shows it again. The urgent case needs all of the following:

- The newest stored activity is `attested`, `changed`, or `renewed`, with the value `completed`.
- Its `created_at` is later than your first run for that organization (the `evaluated_at` of its first 200).
- On the first run that compares it, `attestation` is `null` and `status` is `failed` with a `current_value`.

The reason for the urgency is that the Security posture page may be showing a failing check as Passed.